The transcript-summarizing worker of a podcast hosting service runs for days inside a self-managed Kubernetes pod. Its developer knows that the pod's mounted identity token expires after ten minutes, so she wrote a background timer that rereads the file and rebuilds the Claude API client.

That timer is unnecessary with Workload Identity Federation (WIF), which trades the pod's projected service account token for an Anthropic access token. Kubernetes writes a fresh JWT to the mount path and rotates it before `expirationSeconds` elapses. The Anthropic SDK reads the token from disk on every exchange, so it picks up the rotated file, and it refreshes the Anthropic access token automatically.

This holds once the pod sets `ANTHROPIC_IDENTITY_TOKEN_FILE` to the token's path, along with `ANTHROPIC_FEDERATION_RULE_ID`, `ANTHROPIC_ORGANIZATION_ID`, `ANTHROPIC_SERVICE_ACCOUNT_ID` and `ANTHROPIC_WORKSPACE_ID`. In Python, she then creates the client with `anthropic.Anthropic()` and deletes the timer.